Halfway through a cleanup script, Claude Code asks Lucía whether it may run a shell command she dislikes. The earlier edits look fine and the remaining steps might too. She is in Code Mode, the experimental feature in which Claude writes JavaScript that makes many tool calls, and how she declines matters.

* **No** without a comment, or `Esc`, stops the code. Changes from calls that already finished stay in place and aren't rolled back.
* **No** with a comment refuses that one call, and the code can continue with its other calls.

Lucía wants the rest to proceed, so she answers **No** and adds a comment. To halt everything, she would leave the comment off. These results apply to prompts that aren't labeled as coming from a subagent.